On his second week, a first-year associate needs a quick summary of one deposition transcript and wants to test an argument before it goes into a brief. He has never used Claude. Claude Chat fits this job: it is the Claude web and desktop app at Claude.ai, also available on mobile, and it offers all legal staff a chat interface for conversational drafting, research and analysis. He could type, "Summarize this deposition transcript and flag inconsistencies." Anthropic's legal industry guide says Chat is often the first place a new user starts. It also sets a limit. Each conversation is its own session, so Chat suits one-off tasks that fit inside a single conversation, such as a question, a research summary or an inline draft, rather than ongoing matters.